**The Economist - Graphs: a polling plugin for Claude**

The Economist - Graphs is a plugin listed in the Claude marketplace on claude.com, where it carries the tagline "Polls, charts & insights" and an "Add to Claude" link. According to its listing, the plugin does two jobs with one body of data: it retrieves figures from The Economist's Trump tracker, and it visualises them.

The subject of that data is President Trump's popularity. The listing describes coverage along two lines. The first is geographic: information is available at a national level and also at a state level. The second is topical: information is available on various issues, and the listing names three of them, which are the economy, health care and immigration. Those three are introduced with the word "including", so they are examples of the issues covered and are not presented as the full set.

Marketplace listings for Claude can name the tools that a plugin supplies. The Economist - Graphs lists exactly one, under this identifier:

`economist_trump_approval_tracker`

The name of the tool matches the scope described above. It refers to The Economist, to Trump and to an approval tracker. Despite the general word "Graphs" in the plugin's title, the only dataset that its listing describes is the Trump tracker.